**Set Plugin Installation Setting (Claude API)**

Set Plugin Installation Setting is an endpoint of the Plugins API, called as `POST /v1/organizations/plugins/{plugin_id}/installation_settings/{target}`. It sets or changes the installation setting of a Plugin that the organization owns. The `{target}` segment decides the scope of the write, which is either the whole organization or a single RBAC Group. The endpoint is open to Claude Enterprise organizations only. Claude Platform (Claude Console) organizations and organizations with HIPAA readiness enabled cannot use it.